A key that was never declared cannot appear in an object that Claude returns through structured outputs, the feature that constrains responses to a JSON schema. To get a key back, name it under `properties` in the schema, or add it as a field on the class or schema handed to the SDK. The reason is the rule that objects must set `additionalProperties` to `false`.